An API gateway company is drafting its plan page for Claude models. One tier uses standard data retention, and a proposed second tier offers customers zero data retention (ZDR) while letting them write their own prompts. The developer wants to know whether both tiers can launch right away.

On Claude Platform the two tiers are treated differently. On certain models, a platform needs ZDR terms before it offers end customers ZDR in promptable offerings. Those terms aren't needed to offer any model with standard data retention, so the first tier doesn't wait on them.

For the second tier, the developer asks the company's Anthropic account team whether the requirement applies to the models on offer and by what date to set up user profiles. A user profile lets Anthropic tell one end customer's requests apart from others', and it is required for end customers who get ZDR on certain models.